**Scenario: one Java program, run by day with an operator and by night without one**

A team uses Claude Managed Agents to summarize repositories. The same Java program, built on the Anthropic Java SDK's `client.beta()` API, runs at an engineer's terminal in the afternoon and from a scheduler overnight.

Both runs begin identically. The program enters `try (var stream = client.beta().sessions().events().streamStreaming(session.id()))` and, once inside that block, sends the user message with `client.beta().sessions().events().send(...)`. Reversing those steps could cost it events, because the stream omits anything that occurred before it opened.

The runs diverge when a tool call pauses. That happens under `always_ask`, and under `auto` when there is no determination. The client answers with a tool confirmation event, and how it reaches the verdict is up to the developer: ask a person or apply a rule. In the afternoon the program prompts the engineer. Overnight no one is present, so it denies.

```java
// attended and askOperator are the program's own
boolean allow = attended && askOperator(call.name());

client.beta().sessions().events().send(session.id(), EventSendParams.builder()
    .addEvent(BetaManagedAgentsUserToolConfirmationEventParams.builder()
        .toolUseId(call.id())
        .result(allow
            ? BetaManagedAgentsUserToolConfirmationEventParams.Result.ALLOW
            : BetaManagedAgentsUserToolConfirmationEventParams.Result.DENY)
        .build())
    .build());
```

Here `call` is the paused call, obtained from `event.asAgentToolUse()`, and the block runs only when its evaluated permission is `BetaManagedAgentsAgentEvaluatedPermission.ASK`. The event names the call through `toolUseId` and states the outcome through `result`. When `attended` is false, the prompt is skipped and `DENY` is sent for that ID.